**Operating system and filesystem checks before attaching memory**

One hard condition and one recommendation apply to the machine on which a self-hosted Claude Managed Agents worker materializes memories. The hard condition is the operating system: Linux and macOS qualify as POSIX systems, and non-POSIX systems are unsupported. The recommendation concerns the filesystem, which should be case-sensitive. Both apply whenever a session on a `self_hosted` environment attaches a memory store, which the Python, TypeScript or Go SDK worker downloads and syncs locally.